Step 5 of the `material-contract-schedule` skill, part of the corporate-legal plugin in the GitHub repository anthropics/claude-for-legal, is titled "Consent tracking overlay." It tells Claude to record which of the contracts on the disclosure schedule require consent. The disclosure schedule is the list of Material Contracts, meaning the contracts that meet the purchase agreement's definition of that term. The overlay is an internal document. It is built separately and does not go in the schedule itself.